Someone will need to go and stand in front of each quantity in a containment plan, so every number carries its provenance: an `inventory` row, a shipment record or a `production_output` row. Deciding who does the work is left to a person who knows who is on shift, which is why the required `owner` field stays null and no names are guessed. Both conventions belong to the `ncr-writeup` skill in Anthropic's Claude for Manufacturing plugin.